**A bunch of our Claude Design projects got published as artifacts at once. Can I tie those publishes back to whatever kicked them off?**

You can join them on one identifier. When a member starts a migration run that publishes Claude Design projects as claude.ai artifacts, the Compliance API feed (`GET /v1/compliance/activities`) records `design_systems_migration_started` with a `design_systems_migration_id` such as "dsmg_01HX...". Every `design_project_artifact_published` activity caused by that migration carries the same value. Fetch both types and group by that field:

```
GET /v1/compliance/activities?activity_types[]=design_systems_migration_started&activity_types[]=design_project_artifact_published
```

A publish event that lacks the field was not produced by a migration run.